**Could I regex the opening prompt on each workflow run thread to work out which task it was assigned? (Claude Managed Agents)**

Don't. The API makes no guarantee about that prompt's text, so it shouldn't be parsed.

Some background on what you're looking at: in a Claude Managed Agents (beta) workflow run, the server executes a workflow, which is a program written by the primary thread's agent. On every thread of the run, the first `agent.thread_message_received` event holds the prompt that this workflow wrote. Its `from_session_thread_id` is the primary thread's ID, and the API leaves `from_agent_name` unset, so code that expects a sender name on this event needs to allow for its absence.